A business development rep at a cybersecurity training firm has thirty names ready and a blank page where her messages should be. She needs an opening email for each person, perhaps follow-ups, and something short for LinkedIn.

Drafting those is the role of `outreach-sequence`, part of the Lusha plugin for Claude. As Lusha's listing in the Claude marketplace describes it, the component drafts personalized B2B (business-to-business) outreach: Email 1, optional Email 2 and 3, and LinkedIn copy. It is for contacts the user already has, which matches the rep's thirty names. The drafts come from two inputs. One is a positioning brief from the plugin's `outreach-research` component, covering what the company sells, to which personas, with what proof and against which competitors. The other is Lusha buying signals.